**Q: I'm moving our AWS files to `~/corp-aws` with `inferenceBedrockAwsDir`. The SSO profile and its token just move along with them, don't they?**

The token doesn't. `aws sso login` writes it to `~/.aws/sso/cache` no matter which folder holds the profile. For Claude Desktop SSH remote sessions on Amazon Bedrock, keep a single sign-on profile in `~/.aws`, both on the host and on the device.

If you place that profile in another folder, the Claude Code engine doesn't sign in on a host that reaches AWS only through a proxy. These rules concern sign-in with the host's AWS profile, which requires Claude Desktop 7.37095.0 or later and a Linux or macOS host.